**Do I have to write my own pagination loop for Safety Cases in Python?** *We could have several hundred.*

No. The Anthropic Python SDK handles it for Claude Platform's Safety Cases API (beta):

```python
import os
import anthropic

client = anthropic.Anthropic(api_key=os.environ["ANTHROPIC_ADMIN_KEY"])

cases = client.beta.compliance.review.cases.list(
    updated_at_gte="2026-11-23T18:15:34Z",
    order_by="updated_at",
    order="asc",
    limit=100,
)

for case in cases:
    print(case.id, case.status.type, case.updated_at)
```

The `for` loop fetches further pages as it needs them, so `limit=100` is the page size and not a ceiling on the total. `ANTHROPIC_ADMIN_KEY` holds a Console Admin API key created while the API is available to your organization. On Claude Platform on AWS or Claude Models on Google Cloud (Anthropic managed), use your own credentials and base URL instead.